Breaking changes come first when a different Claude model is tried for speed on the Claude API. Model selection is a migration, so the candidate's breaking changes are applied in a test runner or behind a flag before any timing starts, and the model then runs as it would ship. The full migration is not needed for every candidate; it is carried out for the model that the application then moves to.